A consultant still running Claude Code 2.1.110 finds that when the API is overloaded, his requests fail outright more often than they used to. He wonders whether something in that version gives up sooner.

Version 2.1.110 had placed a cap on non-streaming fallback retries, limiting how many of those retries Claude Code would make. Claude Code 2.1.111 reverted that cap. The changelog gives the reason: "it traded long waits for more outright failures during API overload".

The cap shortened long waits, and the price was more requests that failed completely while the API was overloaded. Moving from 2.1.110 to 2.1.111 removes the cap for him, undoing that trade between waiting and failing.